An estimator is puzzled that she can see the hourly cost figures on her internal costing worksheet but finds them missing from the setup summary she was about to circulate. The `onboarding` skill of the Claude for Manufacturing plugin treats the sensitivity of commercial rates (labor rate, burden rate, margin rules and downtime cost per hour) as a matter of storage and audience, not secrecy from every consumer.

The values may be used and displayed in internal artifacts, such as the cost-basis sheet from `quote-build` and the priced downtime in the morning report. They must never appear in a customer-facing artifact, the readable setup summary, the config profile page, the gaps list, sample data or logs. Her worksheet shows them because it is internal, while the summary belongs to the places that omit them.